# Code Review: Prompt Handling in an MCP Server

This review checks a Model Context Protocol (MCP) server's `prompts/get` handling against specification version 2026-07-28. The server returned these two messages:

```json
[
  {"role": "user", "content": {"type": "image", "data": "base64-encoded-image-data"}},
  {"role": "user", "content": {"type": "resource", "resource": {"text": "Resource content"}}}
]
```

**Blocking: the image has no MIME type.** Image content, which supplies visual context in multi-modal interactions, MUST have base64-encoded data and a valid MIME type. Corrected content:

```json
{"type": "image", "data": "base64-encoded-image-data", "mimeType": "image/png"}
```

**Blocking: the embedded resource is incomplete.** An embedded resource may hold text or binary (blob) data, and three things are mandatory: a valid resource URI, the appropriate MIME type, and either text content or base64-encoded blob data. Only the third is present here. Corrected content:

```json
{"type": "resource", "resource": {"uri": "resource://example", "mimeType": "text/plain", "text": "Resource content"}}
```

**Blocking: nothing is validated.** In testing, argument values passed straight into the returned messages with no checks. Implementations MUST carefully validate every prompt input and output, to prevent injection attacks and unauthorized access to resources. Outputs are covered too, so checking only the incoming arguments would not settle this item.

**Should fix: every failure returns `-32603`.** Servers SHOULD use the standard JSON-RPC codes for common failures. A request naming a prompt that does not exist calls for `-32602` (Invalid params), and so does a request that omits a required argument. The code `-32603` (Internal error) is meant for internal errors in the server.